Two questions come up when setting up Claude on Amazon Bedrock. First, how is traffic routed? For Claude Sonnet 4.5 and later, dynamic routing comes from a global endpoint and guaranteed data routing comes from a regional endpoint. Second, which identifier is listed for the model? Usually it is the ID on the bedrock-mantle endpoint, but a model available solely through Bedrock's bedrock-runtime endpoint appears under its inference profile ID.